**Is there any way to get Manatal's recruiting data into Claude?**

Yes. Manatal has a plugin listed in the Claude marketplace, at claude.com/marketplace/plugins/manatal. The listing describes it as "Your AI recruiting assistant, inside Manatal" and carries an "Add to Claude" link. Its purpose is to bring Manatal into Claude, so that your recruiting data is within reach while you work there. The plugin does this through a set of named tools, such as `get_candidate` and `get_job`, which cover candidates, jobs, matches, notes and several other kinds of record.